`find_one_by` and `include_inherited` are arguments of the Terraform data sources that read one Claude Tag channel or workspace: `anthropic_beta_claude_tag_slack_channel` and `anthropic_beta_claude_tag_slack_workspace`. The first finds the Claude Tag ID (`slch_` or `slws_`) from Slack's own IDs. The second changes which settings are read:

```hcl
include_inherited = true
```

With that value, the data source returns the settings that apply after inheritance instead of the stored ones. The Claude Tag API behind these data sources is in beta, for Claude Enterprise organizations only.